Suppose a Claude API cost review suggests lowering effort, but the project has no eval to check quality against. Lower effort is a tradeoff, exchanging cost for intelligence, so the change isn't applied yet. The same holds for any change whose measurement runs the user hasn't approved. In both cases the `/claude-api cost-optimize` workflow leaves the change as a proposal, with the expected savings and the published quality cost attached.